Jonas, an administrator at an engineering consultancy, is moving staff from pushed device profiles to settings edited in a browser. To save time he leaves several fields blank, assuming the old profile on each laptop will fill the gaps.

Claude Desktop on third-party (3P) doesn't fall back that way. A device whose MDM profile holds keys other than app-behavior keys moves to the Enterprise Admin Console's configuration when its user signs in, on Claude Desktop 2.37337.0 or later. After that move, the app takes only a few keys from the profile, even where the console leaves a setting unset. Before staff sign in, Jonas should compare the profile with the **Desktop 3P** section of **Organization settings** on claude.ai and set in the console the values he wants to keep, by entering them in their fields or importing a configuration file.